`print(response)` is still the last line of a script for a plant nursery's order desk. The developer added it while hunting for the place where Claude's schema-shaped answer ends up, and she is about to write her own text-to-object converter.

No converter is needed. She is using structured outputs, the Claude Platform feature that makes Claude's response follow a JSON schema sent with the request. In the Anthropic Python SDK, when `client.messages.parse` is called with `output_format`, the object that it returns carries the structured result on its `parsed_output` attribute. Her script, which runs on the supported model `claude-haiku-5-5`, reads that attribute:

```python
from pydantic import BaseModel

client = Anthropic()

class OrderLine(BaseModel):
    plant: str
    pot_size: str

response = client.messages.parse(
    model="claude-haiku-5-5",
    max_tokens=1024,
    output_format=OrderLine,
    messages=[{"role": "user", "content": "A lavender in a medium pot, please."}],
)
print(response.parsed_output)
```